As of 2026-07-30, when the MCP Registry Working Group last updated its charter, two Model Context Protocol (MCP) registry efforts stood at different stages. The one under way, marked In Progress and aimed at Q2 2026, was aligning Server Card with the `server.json` server description schema. The one still being ideated, with no target date set, was Registry API v1 GA.